**Where's the help page for the Claude Academy connector?**

It is at academy.claude.com/help/mcp. The Claude Academy connector's listing in the claude.com marketplace points there for anyone who wants to learn more about the connector, which lets Claude search, read, and show courses and tutorials from Claude Academy, Anthropic's free learning site. The help page sits on the same domain as the learning site itself, academy.claude.com, under the path /help/mcp. If the marketplace listing leaves you with questions about the connector, academy.claude.com/help/mcp is the address it gives for more information.